A podcast-hosting service has an agent that writes show notes from uploaded instructions. Whenever the format changes, the developer uploads a fresh package named "show-notes-v2", then "show-notes-v3-final", and edits the agent's configuration to carry the new ID.

Claude Platform's Skills API has versioning built in. The package is a custom skill, and versions are a sub-resource of a skill, nested under its path. The Create Version operation adds a version to an existing skill:

```http
POST /v1/skills/{id}/versions
```

Here `{id}` is the existing skill's ID, such as `skill_abc123`. The developer's habit was to call Create Skill, `POST /v1/skills`, each time. With Create Version, the revisions sit under one skill. In a Claude Managed Agents agent definition, the skill reference's `version` field takes `"latest"` or a specific version number, and it defaults to `"latest"` when omitted.